`git tag` can create a Claude Code plugin's release tag directly, as an alternative to the `claude plugin tag` command. Use the `<plugin-name>--v<version>` format:

```bash
git tag secrets-vault--v2.1.0
```

Going this way comes with one condition: you are responsible for making the `version` in the plugin's `plugin.json` and the `version` in its marketplace entry stay the same.